**Claude's reply was "stopped". Did we lose the work?**

*A teammate and I had Claude Tag working in a Slack thread. Now there's a notice ending `stopped Claude's response in this thread. Mention @Claude to pick up again.` Do I need to restart it?*

No restart is needed. That notice appears when someone selects **Stop** on the working indicator, the marker shown under a request while Claude is working on it. The thread's session is intact, and mentioning `@Claude` in the thread continues it. Avoid `@Claude !restart` here: that command is for a stuck session, and it abandons whatever the session was midway through with no way to resume it.